Two proposals sit on the desk of a CTO at a crop-monitoring company. Both say "use Claude through Google Cloud," and she wants to know who would run the service behind her field-report summaries. The wording is ambiguous because Google Cloud has two offerings for Claude.

One of them is Claude Models on Google Cloud (Google managed). Google operates it, and it forms part of Google Cloud's Agent Platform. Her engineers have two ways to call Claude there. They can use the Anthropic SDK, which in Python provides a client named `AnthropicVertex`, or they can send HTTP requests with cURL to an Agent Platform endpoint URL. If a proposal describes Google as the operator and Agent Platform as the home of the service, it means the Google managed offering.